A model restriction pushed to employees' devices by MDM or as a managed settings file has no effect on work that Claude Code runs on Anthropic-managed VMs, the default location for web, mobile and other cloud sessions. Launching the cloud session from the Desktop app on that same device doesn't change this. The delivery route that covers these sessions is server-managed settings, configured in the admin console with an `availableModels` list of permitted models. Claude Tag sessions stay outside its reach, and so do sessions on self-hosted runners that use Amazon Bedrock or Google Cloud's Agent Platform.